**The name `base` is undefined in a Python server file**

Lena, a freelance developer, pasted a function into her Python Model Context Protocol (MCP) server so that clients could request ready-made instructions for Claude. Her editor now underlines `base.Message` and `base.UserMessage` as unknown names, although `FastMCP` itself is imported at the top of the file.

The function is an MCP prompt, a pre-built set of messages that the server returns to clients. In a FastMCP server, the message types live in the `base` module, which needs its own import alongside the one for `FastMCP`:

```python
from mcp.server.fastmcp import FastMCP
from mcp.server.fastmcp.prompts import base
```

With both lines in place, Lena's prompt function can declare `list[base.Message]` as its return type and return its text as a user message:

```python
return [
    base.UserMessage(prompt)
]
```